A knowledge management lawyer wants associates to draw on years of past matters and model documents when they use an AI assistant. His IT colleague does not want to export the whole archive or build a custom link to it.

Claude has two MCP connectors for document management, according to Anthropic's article "Claude for the legal industry." An MCP connector brings a system's documents and records into Claude. The iManage connector gives Claude permission-bound, auditable access to governed iManage content, including matter history, documents and institutional knowledge, which eliminates the need for bulk exports or custom integrations.

If the firm keeps its files in NetDocuments, that connector lets Claude search and retrieve documents from the repository and draft new documents based on the team's precedents, while respecting the organization's permissions and governance policies.